Suppose a Managed Agents (beta) agent is saved with `{id: "claude-opus-5-6", effort: "high"}`, and a session overrides `model` through `agent_with_overrides` without naming a level. That session runs at the override model's default effort level, because the agent's setting does not transfer. Keeping `high` for the session means repeating `effort` within the override's `model` object.

```python
agent={"type": "agent_with_overrides", "id": "agent_abc123", "model": {"id": "claude-opus-5-6", "effort": "high"}}
```